**The `thinking` parameter during a Claude model switch**

The `thinking` parameter sets a request's thinking type, and the new model must accept that type. Models with preserved thinking, such as Claude Opus 5.5 and Claude Haiku 5.5, answer `thinking: {"type": "enabled"}` with a 400 error. Send this instead:

```json
"thinking": {"type": "adaptive"}
```

Omitting `thinking` entirely also gives adaptive thinking on these models. Requests that set `"disabled"` or `"between_tools"` need a check that the destination model accepts that type.